It is late afternoon, and Ingrid has just finished the first draft of a prompt that has Claude write product descriptions for her furniture shop's website. She is deciding how much checking to do before connecting it to the live catalog.

A developer at this point typically has three options. The first is to test the prompt once and call it good enough, which carries a significant risk of breaking in production on unexpected inputs. The second is to test it a few times and tweak it for a corner case or two, which is better but still leaves gaps. The third is to run it through an evaluation pipeline, meaning automated testing that scores the prompt, and then iterate based on objective data. The third path demands more work and cost upfront and gives Ingrid much more confidence in the prompt's reliability.